Hikers who try Kwame's trail guide in Claude mostly want public things: trail lengths, trailhead directions, difficulty ratings. Only saving a route to a personal list needs an account. He dislikes asking everyone to log in before they've seen a single trail, and has considered splitting the service in two.

Lazy authentication fits this situation. It's a flow for an MCP (Model Context Protocol) server in which some tools work without the user's account. People can use those tools right away, and they sign in only when Claude reaches a tool that needs the account.

With lazy authentication, Kwame keeps one server. A hiker who asks Claude about a trail gets an answer with no sign-in, and signs in later, at the moment Claude reaches the tool that saves a route. He should settle this before writing tool code, along with his other authentication decisions.